**Is `parentSettingsBehavior` safe to delete from our gateway settings file?**

*I'm tidying the `managed-settings.json` we ship for our Claude apps gateway. The `"parentSettingsBehavior": "merge"` line looks like leftover boilerplate, since sign-in only needs the two login keys. Can it go?*

Keep it if your people use Claude Desktop. You're right that it plays no part in routing `/login`, which is handled by `forceLoginMethod` and `forceLoginGatewayUrl`. Its job is different: Claude Desktop delivers the egress allowlist to the Claude Code sessions embedded in it, and the `"merge"` value keeps that delivery working in a gateway deployment.

```json
{
  "forceLoginMethod": "gateway",
  "forceLoginGatewayUrl": "https://claude-gateway.internal.example.com",
  "parentSettingsBehavior": "merge"
}
```